The author of a recipe-planning service has three kinds of data to send to the Claude API from a terminal: a short name, a long nested configuration, and a prompt that is kept in a text file. Squeezing all of it onto one command line has become unreadable.

The `ant` CLI offers three input mechanisms for a request body, and the shape of the data decides among them. Flags suit scalar fields and short structured values, so the name goes in `--name`. A document on stdin, written in JSON or YAML, suits nested or multiline bodies such as the configuration. An `@file` reference pulls a file's contents into a string or binary field, which fits the prompt. This call to the beta agents resource combines all three:

```bash
ant beta:agents create \
  --name "Researcher" --model '{id: claude-opus-5-6}' <<'YAML'
system: "@./prompts/researcher.txt"
YAML
```